**Q: Our HTTPS plugin marketplace needs a tenant header along with the bearer token. I pointed Claude Desktop on 3P at our inference credential helper, which returns `{"token": …}`, and it fails. What format does it want?**

An inference credential helper's `{"token": …}` object doesn't work as output from a marketplace credential helper, the executable set in the entry's `credentialHelper`. For a `url` marketplace, have the helper print a flat JSON object of HTTP headers to stdout:

```json
{"Authorization": "Bearer …", "X-Tenant": "acme"}
```

Claude Desktop attaches every header in that object to each request it makes to that marketplace, which covers your tenant header. This form applies to `url` sources only, so git marketplaces can't use it.